**Our rates are marked sensitive in Claude for Manufacturing, so I take it they're hidden from every report, internal ones included?**

They aren't hidden that broadly. The `onboarding` skill says sensitivity for commercial rates is about "storage and audience, not secrecy from every consumer." Labor rate, burden rate, margin rules and downtime cost per hour may be used and displayed in internal artifacts. Two named examples are the cost-basis sheet from `quote-build` and priced downtime in the morning report. The places where values must never appear are listed as well: any customer-facing artifact, the readable setup summary, the config profile page, the gaps list, sample data and logs.